A WG Lead, meaning a lead of a working group in the Model Context Protocol (MCP) community, may triage and close Specification Enhancement Proposals (SEPs), the design documents that specify a feature or process and explain its rationale. The power covers SEPs that are in the working group's scope. It is also subject to appeal, and the appeal goes to the Core Maintainers.